A data engineer sets out to study what her colleagues ask their AI coding tool, and she needs the actual text of their requests in the logs she collects.

According to the Claude Code ROI guide in Anthropic's claude-code-monitoring-guide repository, user prompt data comes from Claude Code's `claude_code.user_prompt` events in OpenTelemetry logs, and capturing the actual prompt content requires setting `OTEL_LOG_USER_PROMPTS=1`. The guide's example pseudocode query then pulls the last 30 days of those events:

```
userPromptEvents = query {
  from: claude_code.user_prompt
  select: [user.account_uuid, prompt, prompt_length, event.timestamp]
  where: event.timestamp >= now() - 30d
}
```

Each result carries four fields: the account identifier `user.account_uuid`, the `prompt`, its `prompt_length` and the `event.timestamp`. In the guide, this extraction is the first step before the prompts are sent to Claude Haiku for analysis.